**What does an unattended Managed Agents deployment need so that a held tool call doesn't stall it forever?**

It needs a client watching for pauses. In Claude Managed Agents (beta), a session that pauses for tool approval waits indefinitely, so something on your side has to answer the paused call or interrupt the session. Review each call before allowing it. A client that says yes to everything without showing the call to a person gives you the same result as the `always_allow` policy, which runs calls with no approval. Sessions with async tools behave differently in one respect: while a call waits for approval there, the agent's other work isn't stopped.